A backend developer already parses the Claude Compliance API's list of local sessions into a typed record for an internal usage dashboard. Now he is adding a detail view for a single session, and he has started sketching a second data class, assuming the single lookup will come back in another shape.

That second class is unnecessary. `GET /v1/compliance/apps/sessions/local/{local_session_id}` responds with the same session object that the list endpoint returns, so his existing parser handles both. The user's email, `user.email_address`, is also resolved the same way on both endpoints, including being null when the account was deleted or the user is no longer a member of an organization the key may read.

Identical shape does not guarantee identical values. On the list endpoint, `updated_at` is a lower bound that can briefly lag a still-active session's last activity, so the two responses may differ there.